Ravi has a scenario and sample data ready for a new workshop agent that answers research questions, and now wonders where to set its name, tools and instructions.

In Anthropic's agent-sdk-workshop repository, these settings live in the Python file `config.py` of the breakout, the folder holding one use case's agent. He fills in five values:

```python
AGENT_NAME = "My Agent"

TOOL_CATEGORIES = [
    "knowledge",  # pick from COMPONENTS.md
]

SUBAGENTS = [
    "researcher",
]

SYSTEM_PROMPT = """You are a ..."""

DEFAULT_TASK = "The test prompt attendees will run first"
```

`AGENT_NAME` names the agent. `TOOL_CATEGORIES` is a list chosen from COMPONENTS.md, and `SUBAGENTS` lists sub-agents such as `"researcher"`. `SYSTEM_PROMPT` holds the agent's system prompt, and `DEFAULT_TASK` is the test prompt attendees run first. Ravi should aim for a config that works but leaves room to improve.